A director of engineering has five minutes each morning and wants to know what is still burning, without a daily "nothing to report" message.

Routine 5 in Anthropic's oncall-kit, the morning sitrep (situation report), fits. It is read-only and runs on weekdays, at `{{8:30am {{TZ}}}}` in the `templates/routines.md` template. It tells Claude to read `paging-log.md`, the `lessons.md` entries since the last sitrep and the open incident records, then post at most 6 lines. Those lines cover each open incident with its state and a one-line story a fresh reader can land on, yesterday's log-tier observations worth a human eye, and any zombie. A zombie is an incident that is open and silent past a threshold, `{{24h}}` in the template, per the lifecycle rules in `ONCALL.md`.

With no open incidents and no log-tier entries, the routine posts nothing at all.